A function that posts an event to a Claude Managed Agents (beta) session and a function that consumes streamed events need different parameter types in the TypeScript SDK. The outgoing one takes `Anthropic.Beta.Sessions.BetaManagedAgentsEventParams`; the incoming one takes `Anthropic.Beta.Sessions.BetaManagedAgentsStreamSessionEvents`. For storing the agent's tool calls, each event has its own type in the same namespace. An `agent.mcp_tool_use` event is a `BetaManagedAgentsAgentMCPToolUseEvent` (with MCP in capitals), an `agent.tool_use` event is a `BetaManagedAgentsAgentToolUseEvent`, and an `agent.custom_tool_use` event is a `BetaManagedAgentsAgentCustomToolUseEvent`.